A sales engineer named Tomás books many customer demos. Several times a day he asks Claude in his team's Slack channel to look for open time on his calendar, and he wants those lookups to run without an interruption each time.

Claude Tag can use personal connectors, the tools connected on Tomás's own claude.ai account, for requests he makes himself in a channel. Each tool in a connector carries a permission. **Always allow** is one he sets himself, under **Tool permissions**. In a channel thread, Claude uses a tool set to **Always allow** without asking him.

The tool permission takes effect once he has allowed the task to use his connectors, by choosing **Allow** or **Allow with review**. Which results Claude holds for him before they post to the channel still depends on that choice.